`invalid_grant` on a refresh, when signing in with Claude (in beta), reports that the refresh token your app sent has expired or has stopped being valid. The action to take is a new sign-in for that person. One way to meet this error is to retry a refresh with the same `refresh_token` after receiving no response: if the first request did complete, the token was already replaced, and the retry returns `invalid_grant`.